Within a single student worksheet of a tiered science lesson, the cognitive demand should rise from one task to the next, and this holds for every level's worksheet. That requirement is called within-level progressive scaffolding. It is rule R7 of the science reference file (`references/science.md`) that the `k12-lesson-differentiation` skill loads for science lessons, published in Anthropic's anthropics/k12-teacher-skills repository on GitHub.